# Tutorial: a museum companion that narrates and catalogs

This tutorial builds two features in Swift with Claude for Foundation Models, a beta package that lets a `LanguageModelSession` from Apple's Foundation Models framework talk to Claude. It needs Xcode 27 (beta) and an OS 27 beta of iOS, macOS, visionOS or watchOS. Below, `session` is a session whose model is a `ClaudeLanguageModel`.

## Step 1: narrate progressively

```swift
let stream = session.streamResponse(to: "Describe Impressionism for a first-time visitor.")
for try await partial in stream {
  print(partial.content)
}
```

Every `partial` holds the whole answer generated up to that moment. It is a cumulative snapshot and not a delta, so the narration view should overwrite its text on each pass through the loop. Appending would repeat the earlier text.

## Step 2: produce a catalog card

For a Swift value in place of prose, annotate a struct with `@Generable`, explain each property with `@Guide`, and name the type in `generating:`.

```swift
@Generable
struct Exhibit {
  @Guide(description: "Suggested exhibit theme") var theme: String
  @Guide(description: "Visit length in minutes") var minutes: Int
}

let response = try await session.respond(to: "Suggest an exhibit for a family.", generating: Exhibit.self)
print(response.content.theme)
```

Claude fills the struct through structured outputs, so the model's declared capabilities have to include structured output. All `ClaudeModel` constants compiled into the package qualify. A model without the capability makes the call throw `LanguageModelError.unsupportedGenerationGuide`; the package never quietly falls back to something weaker.

## Step 3: plan for photos

If visitors will photograph a painting, hand the image to the framework's standard session API. Conversion to the Claude API's image format is the package's job. Choose a model whose capabilities list image input, since those are the models that declare the framework's vision capability.